**What does an auditor need to check a sample of events?**

Two things: the Access Transparency events you hand over, and an API key that has the Activity Feed scope. From there the auditor follows the same steps your own team would use. Neither party is required to run them, since Anthropic keeps up the record even when nobody checks it. The record in question is your organization's transparency log, a beta part of Access Transparency read through the Compliance API.